A coding agent asked the team's private test runner to execute the suite, and the run passed. Now the Java service has to get that outcome back to the agent.

Claude Managed Agents treats the runner as a custom tool, one that the application executes itself, and accepts the outcome as a custom tool result event sent to the session. In the Anthropic Java SDK (beta API), both params classes live in `com.anthropic.models.beta.sessions.events`:

```java
import com.anthropic.models.beta.sessions.events.BetaManagedAgentsUserCustomToolResultEventParams;
import com.anthropic.models.beta.sessions.events.EventSendParams;

client.beta().sessions().events().send(session.id(), EventSendParams.builder()
    .addEvent(BetaManagedAgentsUserCustomToolResultEventParams.builder()
        .customToolUseId("sevt_abc123")
        .addTextContent("All 42 tests passed.")
        .build())
    .build());
```

`customToolUseId` names the `agent.custom_tool_use` event being answered, and `addTextContent` holds the output. Before running the tool at all, check that event's `evaluated_permission`: confirm an `ask` first, and never run or answer a `deny`.